An hourly rate jotted on a paper timesheet counts only as a note, so it is never the figure used to calculate pay. The rate that counts is the one held in the payroll system's record, whether that system is Gusto or QuickBooks Payroll. Claude is given this rule by payroll-prep, a skill in Anthropic's Small Business plugin.